**Q: My understanding is that once the financial model is built, the initiating-coverage skill has what it needs for all the required charts. Is that right?**

No. The financial model feeds only 8 of the 25 required charts. Task 4 (Chart Generation) of the initiating-coverage skill, in the equity-research plugin of anthropics/financial-services, maps those charts to four origins: 9 come from Task 1 (Company Research), 8 from Task 2 (Financial Model), 6 from Task 3 (Valuation), and 2 from external sources such as Yahoo Finance or Bloomberg. Producing the full set of 25 therefore requires Tasks 1, 2 and 3 all to be complete, plus access to external data. If any of the three tasks is unfinished, the workflow says to stop and tell the user which ones need completing first.